Skills and scheduled tasks in Claude differ in what starts them. A skill, which is a set of instructions for a specific task, runs when someone triggers it. A scheduled task is a saved prompt that Claude runs automatically on a schedule, with the same access as any other task. A common use of a scheduled task is a daily pipeline digest that runs every morning at 8am and posts to Slack.